Subtitle translation for a video platform runs through the Claude API, wrapped in one handler that retries anything that fails. A request with a missing parameter gets resent over and over, exactly like one that hit a temporary outage.

That single catch-all throws away information the Anthropic SDKs provide, since they define a distinct exception class per HTTP status. The fix is a chain of `catch`, `except` or `rescue` clauses, ordered from the most specific subclass down to the base class. Each category that needs different treatment gets its own clause. Retryable failures are 429, statuses of 500 and above, and network errors; other 4xx responses are non-retryable. One caution: a 429 caused by a monthly spend cap is not retryable.

This chain shape applies in Python, TypeScript, Ruby, Java, C# and PHP. Go and Rust are the two exceptions.